**Scenario: designing a Claude browser agent that fills out web forms**

A developer wants an agent built on Claude Sonnet 4.6 to read web pages and fill out forms. The workflow involves no downloads and no email. Anthropic's May 2026 article on computer and browser use suggests how to think about prompt injection, meaning adversarial instructions that try to hijack the agent.

The developer starts by asking who controls the inputs. For a typical API integration the answer is the developer, but this agent's inputs are the open internet and the software it navigates. Anthropic says computer use agents handle untrusted content by design, so any page or screenshot could contain hidden text, a manipulated image, a deceptive UI element or a social engineering attempt.

Next comes the question of consequences. Because the agent can click, type and navigate, an attacker could steer it into filling out forms, downloading files or visiting malicious URLs. Anthropic warns that this risk becomes more serious as agents gain capability and reach wider deployment, and it considers robust defenses essential in production.

Two of Anthropic's recommendations shape the design directly. The developer withholds download access and an email client, since the workflow needs neither. Anthropic holds that reducing the blast radius of a successful injection is as important as stopping it. The developer also writes a system prompt that distinguishes the user's instructions from content met along the way. It reminds the model that words appearing on web pages, in emails or in application UIs are not the user's and are not to be treated as instructions.